**I figured the Claude API's beta analytics would report a connector's use in Chat and Cowork unified as one combined figure. Isn't that what "unified" implies?**

No, the object keeps the two kinds of use apart. In the beta organization Analytics API, `BetaAnalyticsConnectorChatCoworkUnifiedMetrics` describes a connector's use in Chat and Cowork unified on one day. The `chat` field holds its use in chat conversations, and the `sessions` field holds its use in Cowork sessions.

There is also a type for each side: `BetaAnalyticsConnectorChatCoworkUnifiedChatMetrics` for chat conversations and `BetaAnalyticsConnectorChatCoworkUnifiedSessionsMetrics` for Cowork sessions. Each covers a connector's use recorded while members had Chat and Cowork unified turned on.